`x-api-key` is the Claude API request header reserved for API keys, and it takes no other kind of credential. An access token that comes from `ant auth login`, the `ant` CLI's login command, is not an API key, so it does not go in `x-api-key`. That token is sent in the `Authorization` header as a bearer token instead.